**Q: My handler for thread termination reads `session_id` and treats it as the thread's identifier. Is that right?**

That reads the wrong field. In the Claude API's beta webhooks, the `session.thread_terminated` event has a dedicated field, `session_thread_id`, which is the ID of the session thread the event refers to. The `session_id` field identifies the session that triggered the event. The event's data object, `BetaWebhookSessionThreadTerminatedEventData`, also includes `organization_id`, `workspace_id` and a deprecated `id`, which should not be used in new code.

The `data` portion of the payload looks like this:

```json
{
  "type": "session.thread_terminated",
  "organization_id": "...",
  "session_id": "...",
  "session_thread_id": "...",
  "workspace_id": "...",
  "id": "..."
}
```